A nightly script for a community theatre's ticketing system is supposed to pull a seating plan back from Claude Platform and print it. What reaches the printer is a description of the file, with no seating plan in it. The script calls the SDK method `retrieve_metadata`.

The method is doing its job. In the Claude Files API, `retrieve_metadata` corresponds to the GetFile operation, `GET /v1/files/{file_id}`, and it returns a file's metadata. Fetching what is inside the file is a separate operation called DownloadFile, which has its own path:

```
GET /v1/files/{file_id}           GetFile (SDK: retrieve_metadata)
GET /v1/files/{file_id}/content   DownloadFile
```

The fix is to have the printing step use DownloadFile with the same `file_id`. The `retrieve_metadata` call stays useful wherever the script only needs information about the file. Neither operation needs a beta header, as the Files API is out of beta.